`anthropic-workspace-id` is a request header that Claude Platform on AWS requires on inference requests and on resource requests. Neither Amazon Bedrock integration, `bedrock-mantle` or `bedrock-runtime`, uses this workspace header. An application migrating from either one therefore has to begin sending it as part of the move to the Anthropic-operated platform.